**`auth.claude.com` can lag behind the Console**

`auth.claude.com`, Anthropic's authorization server, may not see a change to a Linked billing app right away. A change saved in the Claude Console can take a few minutes to reach it. For that reason, let a few minutes pass after your last saved change before you link a customer. Linked billing is a beta feature of Claude Platform.